"Bets" is League's name for the unit its whole R&D process now runs on, according to CEO Dan Galperin. In a bet, a small team takes two or three weeks to build out an ambitious idea that the healthcare software company would previously have ruled out as taking too long. The team comes back with a working prototype that League can put in front of the market. Galperin described the practice in Anthropic's Q&A about League's adoption of Claude.